Some close data cannot be exported from a ledger. Xero's count of unreconciled lines has to be read off the bank reconciliation screen, so an owner without a Xero connection supplies it alongside the Profit and Loss report and an all-accounts Account Transactions report. MYOB keeps no bank balances, so a bank statement fills that gap. NetSuite and MYOB users without a connection otherwise provide two exports for the month, the P&L and the transaction detail. These fallbacks belong to the month-end-prep skill in Anthropic's Small Business plugin.